Building an AI security server purely for the beta file checks in Inference hooks (Claude Enterprise) does not remove the need to respond to prompts. If such a server can't return a valid allow or deny verdict for a prompt, a tripped circuit breaker won't reset automatically once the server is repaired. The prompt it has to handle is the background test request that Anthropic uses for automatic recovery.